# How to render Zoom video in a Qt widget on Linux with libyuv

The Zoom plugin in Anthropic's knowledge-work-plugins repository includes a Video SDK Linux guide, `raw-data-vs-canvas.md`. Because the Linux SDK has no Canvas API, an application receives YUV420 (I420) frames, made of separate Y, U and V planes, and draws them itself. These steps follow the guide's Qt example.

**1. Install libyuv.** The guide recommends it as the optimized route from YUV420 to RGB.

```bash
sudo apt install -y libyuv-dev
```

**2. Write the converter.** With libyuv the whole function body is one call:

```cpp
#include <libyuv/convert.h>

void ConvertYUV420ToRGB(char* yBuffer, char* uBuffer, char* vBuffer,
                        int width, int height, unsigned char* rgbBuffer) {
    libyuv::I420ToRGB24(
        (const uint8_t*)yBuffer, width,
        (const uint8_t*)uBuffer, width / 2,
        (const uint8_t*)vBuffer, width / 2,
        rgbBuffer, width * 3,
        width, height
    );
}
```

Each buffer is followed by its stride, the length of one row: `width` for Y, `width / 2` for U and V, and `width * 3` for the RGB output.

**3. Declare the widget.** `QtVideoWidget` inherits from both `QWidget` and `IZoomVideoSDKRawDataPipeDelegate`, the interface that receives frames.

**4. Handle each frame.** In `onRawDataFrameReceived`, allocate `width * height * 3` bytes, convert into them, and wrap them in a `QImage` whose cleanup function deletes the buffer:

```cpp
QImage img(rgbBuffer, width, height, width * 3, QImage::Format_RGB888,
          [](void* ptr) { delete[] (unsigned char*)ptr; }, rgbBuffer);

emit frameReceived(img.copy());
```

The guide marks emitting `frameReceived(QImage)` as thread-safe.

**5. Paint.** The connected slot `updateFrame` stores `QPixmap::fromImage(img)` and calls `update()` to trigger a repaint. In `paintEvent`, a `QPainter` then runs `painter.drawPixmap(rect(), pixmap_)` when the pixmap is not null.